**So I fetched my dream from the Claude API and now I want the ID of the memory store it made. I figured there'd be a single top-level field for that, but where is it?**

It sits inside the `outputs` array. In the example `BetaDream` response from `GET /v1/dreams/{dream_id}`, both `inputs` and `outputs` are arrays whose entries carry a `type` and a `memory_store_id`, and `output_behavior` is an object shown as `{"type": "create_new"}`:

```json
{
  "inputs": [{ "memory_store_id": "x", "type": "memory_store" }],
  "output_behavior": { "type": "create_new" },
  "outputs": [{ "memory_store_id": "memory_store_id", "type": "memory_store" }]
}
```

The `inputs` entry names the store the dream read, and the `outputs` entry names the store holding its reorganized result. Since the Dreams API is in research preview, this layout may change without a deprecation period.